OAuth app changes carry a risk while a connector review request is open in sign-up from your connector, a beta Signing in with Claude feature that shows a **Continue with Claude** dialog box. A change that starts a review of the app cancels the open connector request. You then have to wait for the app's review to end and submit the connector request again. The app in question is the one that your live server uses, so check for an open request before you change it.